Amara tests her agency's LLM gateway by raising a designer's monthly spending figure to 80%. Claude Desktop keeps showing 54% under **Settings > Usage**, although the same edit worked for the weekly allowance.

The cause lies in how Claude Desktop reads the gateway's reply to `GET /api/oauth/usage`. In a `limits` entry, `percent` is the share used, from 0 to 100, and that is the number behind a `session` (5-hour) or `weekly_all` (weekly) limit. A `spend` limit is the exception: Claude Desktop takes its share from `utilization` in the `extra_usage` object instead. Amara changed `percent` and left `utilization` at 54.

She fixes it by updating `extra_usage`, which needs all five fields:

```json
"extra_usage": {
  "is_enabled": true,
  "monthly_limit": 50000,
  "used_credits": 40000,
  "utilization": 80,
  "currency": "USD"
}
```